**Worked example: one scenario through both loops**

This example applies ideas from Claude Academy's Teaching AI Fluency course to an imagined class. An instructor's students are making a museum-style exhibit panel about a local river, with help from an AI.

**The container.** The course treats its two loops as nested. Delegation-Diligence comes in at the strategic level: it sets direction, and those decisions create a container. For the exhibit scenario, the instructor regards the students' strategic decisions as that container. Description-Discernment supplies what goes inside, which is the iterative, tactical interaction with the AI.

**The shift.** Following the exercise "Creating Your Loop Scenario", the instructor raises with their own AI partner the need to move the lesson from Delegation-Diligence to Description-Discernment.

**The lenses.** The instructor and the AI then create an activity around the course's three lenses, which all look at the same collaboration.

- *Product* concerns what is being created. A student's first description might be "a panel about the river".
- *Process* concerns the approach. A student might propose outlining the panel before any drafting.
- *Performance* concerns how human and AI interact. A student might ask the AI to pose questions before it offers text.

After each AI response, students apply Discernment, revise their descriptions and try again. The Product description might become "a short panel for visiting children about how the river changed".

**The record.** As the exercise's last planning item, the instructor works out how students will document their growing shared context. In this imagined class, each student saves every version of the three descriptions in order.